**Where `2026-10-21` goes when listing external keys**

The date `2026-10-21` that shows up in example requests for listing an organization's external key configs on the Claude API is neither a query parameter nor part of the path. It travels as the value of a request header named `anthropic-version`. The beta List External Keys endpoint accepts this header as a string and marks it optional.

```bash
curl https://api.anthropic.com/v1/organizations/external_keys \
    -H 'anthropic-version: 2026-10-21' \
    -H "Authorization: Bearer $ANTHROPIC_API_KEY"
```